**Fixing `no matching key exchange method found` on a Claude Desktop SSH host**

To learn whether a host or jump host offers the key exchange required for Claude Desktop SSH remote sessions, open a terminal on a device and run `ssh -S none -o KexAlgorithms=ecdh-sha2-nistp521 <host>` with that machine's name. For a port other than 22, include the port option:

```
ssh -S none -o KexAlgorithms=ecdh-sha2-nistp521 -p <port> <host>
```

If the output shows `no matching key exchange method found`, the fix has two steps: put `ecdh-sha2-nistp521` in the server's `KexAlgorithms` setting, then reload the SSH server.